**Long conversations with thinking on: can the reasoning from turn one still be adding to my input at turn ten?**

*I'm fairly new and thought each turn's reasoning got thrown away.*

It can, depending on the model. On Claude models that keep thinking from all prior turns, the thinking blocks (the reasoning portions of assistant messages) from previous assistant turns count toward your input tokens. That comes on top of the current assistant turn's thinking, which also counts. What you had in mind describes the other group, models that keep only the last turn: there the API strips the earlier blocks and they aren't counted. To see the total for your own chat, send the full history, thinking blocks included, to Claude's token counting endpoint with the `model` you use.